**One-shot prompting as the starting point**

One-shot prompting places a single example, one sample input with its ideal output, in a prompt for Claude. It is the recommended simple starting point when adding examples. More examples come afterward, as needed, which turns the prompt into a multi-shot prompt. The process is iterative: test the prompt, review the evaluation results, and add examples based on what those results show. A tweet sentiment prompt might begin with one ordinary tweet and later gain a sarcastic one.